Building a managed configuration for Claude Desktop starts without any account: the administrator launches the app on an admin workstation and stays at the login screen, neither signing in nor creating an Anthropic account. From there, the macOS menu bar, or the ☰ application menu at the top-left of the login screen on Windows and Linux, leads to **Help → Troubleshooting → Enable Developer Mode**. With Developer Mode on, the configuration window for an MDM profile opens through **Developer → Configure Third-Party Inference…**.